Keeping a predefined subagent up to date with new versions takes an explicit setting in Anthropic's Terraform provider, since leaving the version out holds the entry at the version that was latest when the agent was added. The way to track new versions is to pass in the `version` attribute of the agent being referenced. That value goes into `version` on the `agent` entry in `subagents.enabled.predefined_agents`, under `multiagent.multiagent_20261001` of the `anthropic_beta_agent` resource. Here `writer` names the referenced `anthropic_beta_agent`.

```terraform
subagents = {
  enabled = {
    predefined_agents = [{
      agent = {
        id      = anthropic_beta_agent.writer.id
        version = anthropic_beta_agent.writer.version
      }
    }]
  }
}
```